**Old SPIRE keys in an inline JWKS expire on Anthropic's side after rotation, correct? I only plan to append new ones.**

They don't. Stale keys left in the inline JSON Web Key Set (JWKS) of an Anthropic federation issuer remain trusted indefinitely, so appending alone is not enough.

SPIRE rotates its JWT signing keys often, by default on the same schedule as its CA (`ca_ttl`, 24 hours). An issuer registered with inline keys instead of a discovery URL has to be updated at each rotation, and the order matters:

1. Add the new key before workloads start presenting JWT-SVIDs (SPIFFE identity tokens) signed with it to Anthropic's token-exchange endpoint.
2. Remove each superseded key once the tokens signed with it have expired.